Nadia is a student building her first Zoom bot on Linux. The program stops at the sign-in step, and she cannot tell whether her credentials are missing, her token is bad, or the request simply took too long.

The Zoom Meeting SDK for Linux distinguishes these cases with `AuthResult`. On the `IAuthService` interface, `SDKAuth(AuthContext&)` authenticates with a JWT, and `GetAuthResult()` returns the auth status:

```cpp
AuthResult result = m_pAuthService->GetAuthResult();
```

The Linux reference in the partner-built Zoom plugin (anthropics/knowledge-work-plugins) lists these values. `AUTHRET_SUCCESS` means authentication was successful. `AUTHRET_KEYORSECRETEMPTY` means the key or secret is empty. `AUTHRET_JWTTOKENWRONG` means the JWT token is invalid. `AUTHRET_OVERTIME` means the operation timed out.

Nadia's result is `AUTHRET_JWTTOKENWRONG`, which points her to the token itself and not to an empty key or secret or a timeout.